When an oncall investigation needs data that Claude cannot reach through any connection of its own, the fallback is to ask the people in the Slack thread, once per audience, for one of three things: a paste, an export, or a link pinned to the time window. Where access does exist, it comes from credentials that an admin configured and that Claude holds and uses directly. The claude-tag-oncall plugin in the anthropics/claude-tag-plugins repository calls these credentials agent connectors.